Anthropic's MCP connector, currently in beta on Claude Platform, does the job that a separate Model Context Protocol (MCP) client would otherwise do. A Messages API request points at a remote MCP server, and Claude can then use the tools that the server offers. The feature has a reachability condition: the server has to be publicly exposed through HTTP. A local server that communicates over STDIO is outside its scope and cannot be connected directly.